Lena's Claude Code settings file has grown a pattern: each folder Claude may change appears twice in the allow list, once for editing and once for reading. She reasoned that Claude can't modify code it isn't permitted to look at, so she paired the entries by hand:

```text
Read(/src/**)
Edit(/src/**)
```

The first line is redundant. In Claude Code, an `Edit(...)` allow rule also grants read access to the same path, so a matching `Read(...)` rule isn't needed. Lena can delete it and leave a single entry in `permissions.allow`:

```text
Edit(/src/**)
```

`Edit(...)` is a path-pattern permission rule, and it applies to the Edit, Write and NotebookEdit tools. With that one allow rule, Claude can both read and change the files the pattern matches. The read grant is for the same path, so `Read(...)` rules for other folders stay in her list.